Players of a tabletop wargame ask a Go chatbot about edge cases, and its lookup tool returns whole rulebook chapters. The developer wants those chapters cached for later API calls in the conversation but can find nowhere in the loop to mark the result.

The loop is the Go SDK's tool runner (beta), which runs tools when Claude calls them. The marker is `cache_control`, which enables prompt caching. The Go runner does not currently let you set it on the outer `tool_result` block, so it goes one level down, on the content block that the handler returns:

```go
return anthropic.BetaToolResultBlockParamContentUnion{
	OfText: &anthropic.BetaTextBlockParam{
		Text:         chapterText,
		CacheControl: anthropic.NewBetaCacheControlEphemeralParam(),
	},
}, nil
```

Here `chapterText` holds the rulebook chapter. The change lives entirely inside the tool's handler function.